**Observe mode ended: not evaluated yet** is a title on the Claude Approvals check in GitHub. Observe mode is the mode in which that check normally ends neutral, which GitHub counts as passing. To get an evaluation after seeing this title, push a commit or rerun the Claude Approvals check. Be aware that a pull request with auto-merge turned on can merge at once if the check then passes.